**Support reply: "Can Claude install my preferred PDF package?"**

*Ticket:* Our app uses the Claude API code execution tool to pull tables from invoices. Our prompt tells Claude to install a package first. How do we make that work?

*Reply:* Installing it isn't possible. The code execution container has no internet access and allows no outbound network requests, a restriction made for security. It is also fully isolated from the host system and other containers, and it can access files only in the workspace directory. Claude therefore cannot download or install packages at runtime, and only the pre-installed libraries are available.

The included file-processing libraries cover this kind of task:

- PDFs: pypdf, pdfplumber, pypdfium2, pdf2image, pdfkit, tabula-py, reportlab[pycairo] and Img2pdf
- Spreadsheets and tabular data: openpyxl, xlsxwriter, xlrd and pyarrow
- Word, PowerPoint and images: python-docx, python-pptx and pillow

For the analysis afterward there are pandas, numpy, scipy, scikit-learn and statsmodels. Charts can use matplotlib or seaborn, math can use sympy or mpmath, and tqdm, python-dateutil, pytz and joblib are there as utilities.

Remove the install step and ask for pdfplumber or tabula-py instead. To receive the finished spreadsheet, have Claude copy it into `$OUTPUT_DIR`, the directory whose top-level files are captured after each Bash call:

```bash
python /tmp/extract.py && cp /tmp/invoices.xlsx "$OUTPUT_DIR/" && ls "$OUTPUT_DIR"
```

The matching `bash_code_execution_result` shows `return_code` 0 on success and the `ls` output in `stdout`. Its `content` list has an entry with the `file_id` that your app uses to retrieve the spreadsheet from the Files API.